Staff like having fewer permission pop-ups, but their administrator, Grace, wants that convenience to shut off whenever the purchasing system is connected. She is asking whether Auto mode, which Cowork in Claude Desktop shows as **Automatically approve**, can be disabled for a single connector. In Claude for Government it cannot be disabled for one connector alone.

The control she needs sits with the connector's tools. For a connector that an administrator adds, she opens **Tool policy** on the Config page and switches off the tools Claude should not use. A tool that is off is blocked, and users' controls for it are locked.

Grace should check the list for gaps. Tools not listed in **Tool policy**, including tools the server adds later, have no rule from the organization, so the user's own choices decide whether Claude asks first.